A student building a study-group bot for Zoom chat has blocked out a weekend for sign-in and consent screens, believing that someone must log in before the bot can post.

That work isn't needed for bot messages. According to the API Selection Guide in the team-chat skill of the partner-built Zoom plugin (anthropics/knowledge-work-plugins), Zoom's Chatbot API doesn't require user login, because it uses the `client_credentials` flow. The app exchanges its own client ID and secret for a token with no user interaction:

```javascript
const credentials = Buffer.from(`${CLIENT_ID}:${CLIENT_SECRET}`).toString('base64');
const response = await fetch('https://zoom.us/oauth/token', {
  method: 'POST',
  headers: { 'Authorization': `Basic ${credentials}` },
  body: 'grant_type=client_credentials'
});

const { access_token } = await response.json();
```

The token covers bot actions only and is sent as a bearer token to `https://api.zoom.us/v2/im/chat/messages`. Login and consent belong to the Team Chat API, which posts as a user.